**`ILiveTranscriptionMessageInfo`**

`ILiveTranscriptionMessageInfo` is the Zoom Video SDK type that carries each caption, received as a pointer in the Windows transcription example of the partner-built Zoom plugin (Anthropic's knowledge-work-plugins repository). Its `getSpeaker()` method returns an `IZoomVideoSDKUser*`, whose name comes from `getUserName()`. `getMessageContent()` returns the text as a `const zchar_t*`, and `getTimeStamp()` gives the time. The info, speaker and text pointers are each checked for null before use.

```cpp
IZoomVideoSDKUser* speaker = info->getSpeaker();
if (speaker) {
    msg.speakerName = speaker->getUserName();
}
```